**Defining a schema for Purview labels in Inference hooks file frames. Is the tenant ID always filled in?**

No, make it nullable. A Microsoft Purview Information Protection label has three fields: `type`, the string `"mip"`; `label_id`, a string holding the label's GUID; and `entra_tenant_id`, a string or null holding the GUID of the tenant the label names. Both GUIDs are lowercase and have no braces. `entra_tenant_id` is `null` whenever the label doesn't name exactly one tenant as a GUID.

```json
{
  "type": "mip",
  "label_id": "33333333-3333-3333-3333-333333333333",
  "entra_tenant_id": null
}
```

These objects appear in `file.sensitivity_labels.labels` on the file frames your AI security server receives through file checks, a beta feature of Inference hooks for Claude Enterprise organizations.